"Your receipt from Anthropic" is the subject line to search for when looking for earlier Claude Team plan invoice emails. Every Team plan invoice is emailed automatically to the organization's billing email address, or to each of them if there are several. Anyone who receives those messages can search their mailbox for that subject line to find previous invoices.